**The value 500 for `crossAx`**

To avoid a possible repair prompt from Excel, Anthropic's xlsx skill has Claude write `chart.y_axis.crossAx = 500` on certain charts built with the Python library openpyxl. The instruction is conditional and appears among the skill's openpyxl gotchas. The charts it covers are those that use a `DateAxis`.